**Q: Claude Desktop 3P, remote Code sessions: how do I control which SSH client our laptops use?**

Two settings choose the client: `sshTransport` and `sshClientPath`. They concern the device side of an SSH remote session, the kind of Code session in which the Claude Code engine runs on a remote host while the interface stays in Claude Desktop on third-party (3P). To reach the host, Claude Desktop connects through either the device's OpenSSH client or its own built-in SSH client. It applies the host's entry from the device's `~/.ssh/config`, and it prompts in the app if the host asks for a password or a one-time code. Windows devices have further requirements of their own, and SSH remote sessions on 3P need Claude Desktop 1.40609.0 or later.